**Is there anything in the Claude marketplace from Introhive? I keep hearing the name at my firm.**

Yes. Introhive is listed as a plugin in the Claude marketplace on claude.com, at https://claude.com/marketplace/plugins/introhive. Its tagline there reads "Power your AI with firm-wide relationship intelligence." Relationship intelligence, as Introhive uses the phrase, refers to information about a firm's collective network of relationships, such as who at the firm knows a given prospect. The plugin's page has an "Add to Claude" link, which opens in a new tab, and it describes the product being offered as the Introhive MCP Server.